**When an MCP App view restarts from its HTML**

A view, meaning a rendered instance of an MCP App's UI in Claude, may stop running while a card stands in for it in the conversation, and then begin from the app's HTML when it loads again. Two situations that can lead to this are a view that the user has not yet seen and a view that has requested `inline`. The behavior belongs to views whose `availableDisplayModes` list names `fullscreen` and omits `inline`.